One supervising professor for 5–10 students, a handful of cases per student alongside classes, and complete turnover every semester: this is why law school clinics are called structurally capacity-constrained in Anthropic's legal-clinic plugin. Its stated response is to reduce the time taken by intake write-up, first drafts, research starting points and status updates, letting the same people serve more clients while students give more time to analysis and strategy. Both the description and the goal appear in the plugin's cold-start-interview skill in the claude-for-legal repository.